**I've maintained a few CI integrations, and time limits get handled differently everywhere. What mechanism does the Claude Code base action use to stop a run that goes on too long?**

The Claude Code base action enforces timeouts through a `timeout` command wrapper. The base action's CLAUDE.md, in the `base-action` directory of the anthropics/claude-code-action repository, lists this among its important technical details with the words "Timeout enforcement via `timeout` command wrapper". The base action is the GitHub Action that allows running Claude Code within GitHub workflows, so when you trace how it applies a time limit, the `timeout` command wrapper is the mechanism to look for.